**Two different incidents, the same final step**

A florist network's order-routing agent runs on self-hosted Claude Managed Agents. On Monday the operator stopped a suspect sandbox the regular way, and on Thursday he dealt with a Kubernetes pod stuck in `Terminating`. Drafting a checklist, he wonders whether the two cases end differently.

They end the same way: revoke and replace each credential that the sandbox could read. One example is the environment key of a worker that polls for work. The server API key deserves a look as well, because code that has it can unpause agents.

His checklist also notes what revocation may leave behind. Event streams that a leaked key or worker token opened can stay open until the servers are restarted, and a restart erases a server that has no database. A stream that a single sign-on token opened ends a minute after the token expires.